**Best way to tell advisor threads from normal subagent threads?**

Look at the type on the thread's `agent` field. In Claude Managed Agents (beta header `managed-agents-2026-04-01`), a thread created for a platform advisor consultation, where the working model asks a stronger roster model for guidance, has `thread.agent.type` equal to `"advisor"`. That check is the dependable way to separate it from an ordinary child thread, and it is more reliable than matching on the name `anthropic.advisor`. In Python:

```python
BETAS = ["managed-agents-2026-04-01"]
thread = client.beta.sessions.threads.retrieve(thread_id, session_id=session.id, betas=BETAS)
is_advisor = thread.agent.type == "advisor"
```